An operations director is about to approve tooling based on a design comparison. Before reading the details, she wants to know how much of the scoring rests on real calculation and how much rests on rough figures or opinion.

The trade-study-report skill in Claude for Manufacturing puts that information in the header. The header counts the scores by basis, meaning how many came from analysis, how many from estimate and how many from judgment. The skill's example reads: "14 analysis, 5 estimate, 6 judgment." From one line like that, the director sees the mix of evidence behind the ranking before she reaches any individual cell. For a particular score, the comparison table goes further and cites its source, following the skill's `matrix-and-scoring.md` reference.